**Q: Standalone Claude Console org, no parent. Who turns on the Compliance API?**

An organization admin does, provided the organization is eligible. "Standalone" here means a Claude Console organization that has no parent organization above it. The Compliance API is the set of `/v1/compliance/*` endpoints, which includes the Activity Feed of organization events. The role is different from Claude Enterprise, where the primary owner enables the API for all linked organizations together. Organizations with Enterprise Frontier Safeguards have their own setup guidance, so don't assume that the organization admin answer carries over to them.